An IT manager at a construction firm keeps a spreadsheet explaining what each tersely named machine identity is for, and the spreadsheet keeps drifting out of date. The note can live on the identity itself. When creating a service account with the Claude API's beta endpoint `POST /v1/organizations/service_accounts`, he can fill in `description`, an optional free-text string of up to 2000 characters. It may also be null or left out.

Unlike `name`, which is a slug limited to lowercase letters, digits and hyphens, `description` takes ordinary prose:

```json
{
  "name": "site-report-bot",
  "description": "Summarizes daily site reports for the project managers."
}
```

The example response object includes a `description` field. The request must use an `org:admin`-scoped OAuth access token, as Admin API keys are not accepted.